**No workspaces on our cloud platform, so what scopes the refusal token?**

*I'm new to this. We call Claude through Claude Models on Google Cloud (Google managed) and also Amazon Bedrock.*

Your caller identity scopes it. A fallback credit token is what a refusal returns so that your retry on another model gets a cache discount; the feature is in beta on the Messages API. Three platforms have no workspaces: Amazon Bedrock, Amazon Bedrock (bedrock-runtime), and Claude Models on Google Cloud (Google managed). On each of them the token is bound to your caller identity, so make the retry under the same identity that received the refusal. These three accept the `fallback-credit-2026-07-01` or `fallback-credit-2026-06-01` beta header.